**Retrospective: an afternoon lost to a reflection probe in a Claude C# project**

*What happened.* An automated coding session was adding cache diagnostics to a service built on the official Anthropic C# SDK for the Claude API. It was unsure of two property names, so it wrote a small program that listed the SDK's members by reflection and launched it with `dotnet run`. The first compile was slow enough that the environment moved it to the background, and the session then spent its turns polling for output.

*What would have worked for the SDK name.* Class and property names can be read straight out of the installed assembly:

```
strings ~/.nuget/packages/anthropic/*/lib/*/Anthropic.dll | grep -i PreviousMessage
```

This search is fast, and it is enough for the purpose. The property in question was `PreviousMessageID`. Cache diagnostics is a non-beta feature, so the request goes through `client.Messages.*` and sets `Diagnostics = new() { PreviousMessageID = ... }`, with `CacheControlEphemeral` and `ContentBlockParam` as the related types.

*What would have worked for the wire name.* The session also wanted to log the response field that the API's JSON calls `output_tokens`. A grep for that text would not have surfaced it, because the DLL stores snake_case wire names differently. No search is needed: C# properties are the PascalCase form of the wire field, which gives `response.Usage.OutputTokens`, and likewise `response.StopReason` for `stop_reason`.

*The check that was skipped.* Writing the best guess into `Program.cs` and compiling settles the question. A wrong member name produces `error CS1061: 'X' does not contain a definition for 'Y'` within a few seconds, sooner than any reflection probe finishes.

*Action items.* Use `strings | grep` for class and property names, convert wire names to PascalCase by hand, and let the compiler confirm both.